**At what moment does unparseable tool JSON blow up?**

*Code review question. We have both a manual streaming loop and a streaming tool runner in Python (Claude API), with eager input streaming on. What should each `try` enclose?*

The `ValueError` comes out while you iterate the stream, so the guard has to cover iteration. In the manual loop, wrap the stream itself; a `try` around only the final-message read sits too late:

```python
try:
    with client.messages.stream(
        model="claude-opus-5-6", max_tokens=64000,
        tools=tools, messages=messages,
    ) as stream:
        for event in stream:
            ...
        response = stream.get_final_message()
except ValueError:
    ...  # re-issue the turn, with a retry limit
```

With the beta `client.beta.messages.tool_runner(..., stream=True)`, put the `try`/`except ValueError` around the `for ... in runner` loop.